**Colon or equals sign? Naming Claude betas in four SDKs**

Enabling two experimental Claude API features looks nearly the same across several Claude SDKs, with punctuation as the main difference. Python joins the parameter to its list with an equals sign:

```python
betas=["feature1", "feature2"]
```

Ruby and TypeScript use a colon:

```ruby
betas: ["feature1", "feature2"]
```

PHP also uses a colon:

```php
betas: ['feature1', 'feature2']
```

The call itself goes through the beta namespace, which is written `client.beta` in Python, Ruby and TypeScript and `$client->beta` in PHP.